A bookkeeper for a family plumbing business asks AI about an upcoming filing. The answer includes a due date, a rule and a price, and she is ready to copy all three into the owner's calendar and budget. Claude Academy's AI Fluency for Small Businesses course would have her stop there, since it teaches that Discernment, the judging of what AI returns, is not optional. Specific claims should be flagged for verification against primary sources, and the course names regulations, pricing data and deadlines as examples. So she marks the date, the rule and the price as unverified, looks each one up in a primary source, and enters them only after the check.